Two stacks sit side by side on a reviewer's screen at a company that sells a Claude-based helpdesk to retailers. One is for the company's own storage and one is for a single retailer's bucket. The string that Anthropic must present differs in length between them, and the reviewer suspects a typo.

Both can be right. In the Enterprise Frontier Safeguards (EFS) CloudFormation template for an Amazon S3 bucket, Anthropic must pass an `sts:ExternalId` to assume a role, and the value depends on the UserProfileId parameter:

- With a UserProfileId: `anthropic-efs:${OrganizationId}:${UserProfileId}`
- Without one: `anthropic-efs:${OrganizationId}`

OrganizationId is the Anthropic organization id, not an AWS Organizations id. UserProfileId starts with `uprof_` and identifies one customer. The retailer's stack must not be deployed without it: left empty, the roles accept calls that Anthropic makes for the whole organization, which can include the company's other customers. Changing either value later cuts off Anthropic's access.